Marco wrote a Claude Code mod that shows a long test report, and the panel it opens feels cramped: too short above the prompt on his laptop, too narrow beside the conversation on his monitor. The size hints he needs are two optional fields of `$.ui.open`, the call that opens a pane.

`rows` asks for a height and applies when the pane sits above the prompt; without it, the pane gets a third of the space. `columns` asks for a width and applies when the pane sits beside the transcript, capped at 45% of the terminal's width. If the user has resized a side pane, their width is used instead.

```javascript
await $.ui.open({ id: 'report', rows: 20, columns: 60 })
```

His teammates on the VS Code extension won't see any change, because the extension ignores both fields and picks the pane's size on its own.